A developer deciding whether to rely on a Linked billing app in production should expect that endpoints may shift, parameters may be altered and behavior may differ over time. The reason is that Linked billing apps are part of Claude Platform OAuth, which Anthropic classifies as a Beta Service, meaning prerelease software. Anthropic cautions that production use might not be a good fit for it.